A new hire at a property management company inherits server code whose functions do not say what they accept or return. Her team lead asks whether such annotations are needed only on the public tools or everywhere.

Everywhere is the answer in the Python MCP Server Implementation Guide, a reference file of Anthropic's mcp-builder skill in the anthropics/skills repository. It says to use type hints throughout. Type hints are Python annotations that declare the types of parameters and return values. The guide imports `Optional, List, Dict, Any` from `typing` and gives this example:

```python
from typing import Optional, List, Dict, Any

async def get_user(user_id: str) -> Dict[str, Any]:
    data = await fetch_user(user_id)
    return {"id": data["id"], "name": data["name"]}
```

Here `user_id` is annotated as a string, and the return value as a dictionary with string keys and values of any type. She can annotate the inherited functions in the same way.